A user who wants a ranking, a trend, a comparison, a breakdown or a KPI (key performance indicator) from a connected business database can have it computed from governed definitions. Those definitions belong to a semantic layer, a shared set of metric definitions, dimensions and table relationships. Asking questions of this kind through Claude is one of the capabilities of the marketplace plugin named Motley AI.